**Fast mode on Opus 4.8 in Claude Code launched at 2.5x the normal price, right?**

No, 2.5x was the speed figure. Claude Code 2.1.154 offered fast mode on Opus 4.8 at 2x the standard rate for 2.5x the speed, which its changelog called a fraction of the previous cost. That release also deprecated the environment variable `CLAUDE_CODE_OPUS_4_6_FAST_MODE_OVERRIDE`, with removal set for 06/01. Anyone who still wanted fast mode on Opus 4.6 was told to switch models first and then turn the mode on:

```
/model claude-opus-4-6[1m]
/fast on
```